The **+ MCP Server** picker for an agent in the Claude Console may not list an Anthropic MCP tunnel that was just created. The `/create-docker-mcp-tunnel` command gives two causes: the tunnel has no active certificate, or it is being looked for in the wrong workspace. Registering a CA (certificate authority) certificate on the tunnel addresses the first, and opening the session in the tunnel's own workspace addresses the second.